A research director has the background write-up, the spreadsheet model, the valuation and a zip of charts sitting in a folder. What he still lacks is one document that a reviewer can read from start to finish.

Task 5, Report Assembly, is the step of the initiating-coverage skill that compiles it. The skill, published in Anthropic's anthropics/financial-services repository, creates first-time equity research reports in five tasks, and this last one has the widest prerequisite: all previous tasks, 1-4, covering company research, financial modeling, valuation analysis and chart generation. Claude is instructed to verify that these inputs exist before starting.

The output is the final report, 30-50 pages long, delivered as a .docx file and nothing else. Since the skill never moves on by itself, the director has to ask for it:

```
"Do Task 5 for Tesla"
```